Compare the installed SDK version with the latest release before planning a Claude Opus 5.6 migration that uses a model constant for `claude-opus-5-6`. The constant arrives with the latest release, so an update is needed to get it. Should the update move the project onto a new major SDK version, a second task joins the plan: migrating to API version `2026-10-21`.